**Finding out what Claude sent to a remote MCP tool**

After `client.Beta.Messages.New` returns from an MCP connector request (beta, Anthropic Go SDK), a developer may want a record of every MCP call: the server, the tool and the input. Those details are in the response's content blocks. Looping over `response.Content` and calling `AsAny()` on each block yields its concrete type. The case that exposes `ServerName`, `Name` and `Input` is `anthropic.BetaMCPToolUseBlock`.

```go
for _, block := range response.Content {
    if call, ok := block.AsAny().(anthropic.BetaMCPToolUseBlock); ok {
        fmt.Println(call.Name, "on", call.ServerName, "with", call.Input)
    }
}
```